Plugin hooks in Claude Code, defined in a plugin's `hooks/hooks.json`, get no plugin-name prefix. That sets them apart from plugin skills and agents, which receive names like `/my-plugin:deploy` and `my-plugin:reviewer`. The consequence appears after converting a `.claude/` setup: if a hook is still in your settings file, such as `.claude/settings.json`, and also in the plugin's `hooks/hooks.json`, it runs twice every time its event fires.